**Comparing a skill against a baseline**

A side-by-side comparison shows whether a custom skill helps Claude: identical test prompts, once with the skill and once without, reported with pass rates, timing, and token counts. Cowork and Claude Code both offer this, and they execute all of the runs in parallel. Chat instead goes through prompts one by one and shows the results inline. The tool behind the comparison is Anthropic's `skill-creator` skill, which Claude Code users add by installing it as a plugin.